**Q: Someone will forward this slide without context. Does the S&P Global funding-digest output say where its data came from and when it was made?**

Yes, in the footer. The funding-digest skill in the S&P Global plugin (anthropics/financial-services repository) specifies a line of small, medium-gray text at the bottom of the slide, using this template:

"Deal Flow Digest · [Period] · Sources: S&P Global Capital IQ · Generated [Date]"

The bracketed parts are placeholders: [Period] is the period that the digest covers and [Date] is the date of generation. The line credits S&P Global Capital IQ for the data. The mandatory AI disclaimer also sits in the footer area.